Early February 2026 is the cutoff for the genomes that Claude can reach through its metagenomic database plugin: anything released later is absent. The reason is that the underlying data is a fixed snapshot of proteins from genomes and metagenomes in public sequence archives. The plugin, listed in the Claude marketplace, is named mgdb.